A higher price per token does not always mean a higher bill for a finished task. On more complicated, long-running work in particular, Claude Fable 5 costs less per task in some cases even though each token costs more, Vladislav Tankov said in an interview Anthropic published in August 2026. Cost per task is one of three rankings, alongside quality and speed, in the model leaderboards maintained by his company, JetBrains.